The three authentication paths of Claude in Amazon Bedrock (the Messages API on the `bedrock-mantle` endpoint) each serve a different security requirement. A Bedrock service role is the recommended path and uses AWS-managed keys. IAM assumed roles cover identity federation, where developers come in through a corporate identity provider. Bearer tokens, which AWS names Amazon Bedrock API keys, let a caller skip request signing and are the least preferred of the three. Pick the path by matching it to the security requirements of your application.